The tool type `computer_20251124` declares a computer-use tool, and four models reject it with a 400 of the form `'<model>' does not support tool types: computer_20251124.` Claude Opus 5.5 rejects it on the Claude API. Claude Sonnet 5.5 rejects it on the Claude API and Google Cloud, while Amazon Bedrock still accepts it for that model. Claude Opus 5.6 and Claude Sonnet 5.6 reject it as well, Amazon Bedrock included. Declare the toolset instead:

```json
{"tools": [{"type": "computer_toolset_20260801"}]}
```